**Debugging report turned question:** "A file-processing subagent in my Claude Managed Agents session finished, but one step never happened. I suspect the `auto` permission blocked a tool call. Wouldn't a block have stopped the subagent, or at least appeared in the stream I'm reading?"

**Expert reply:** Neither. When the server denies a subagent's call under `auto`, the subagent gets an error tool result and carries on working. Calls that pause for your approval are cross-posted to the primary thread, but denials are not, so the session stream shows nothing. To confirm your suspicion, read that subagent's own thread stream: the denied call's event and its error result exist only there. This applies to multiagent sessions in Managed Agents, which is in beta.